**`created_by: null` and the recorded creator shapes**

`created_by` is `null` on a Claude Enterprise Plugins API plugin when no creator is recorded, as with plugins synchronized from Git. A recorded creator can look like either of these:

```json
{"type": "user_actor", "user_id": "user_...", "email_address": "..."}
{"type": "api_actor", "api_key_id": "apikey_..."}
```

A `user_actor` is a person in claude.ai, and its `email_address` might be `null`. An `api_actor` is an API key. Other actor types might appear, so a parser should not assume there are only two.